With `ant auth print-credentials --access-token`, refreshing is built in. This `ant` CLI command prints the active profile's access token for the Claude API, and two conditions make it refresh the token first: the token has already expired, or it is near expiry. In either case the refresh happens before anything is printed, so the output is the refreshed token and not the old one.